`compliance_configuration_restricted` is the error code that the Claude Tag API (beta, Claude Enterprise organizations only) returns with `403` to an organization that has a restricted compliance configuration, such as zero data retention. For that organization, the error applies to every Bundle `POST`. A request that only removes repositories or plugins gets the same `403` as one that adds them.